On her MacBook, Yuki keeps SSH keys in an agent that listens on a local socket file. Commands that Claude Code runs in its sandbox can't connect to that agent, and she has been running them herself in a second terminal.

The macOS sandbox blocks every Unix socket by default, because `sandbox.network.allowUnixSockets` is unset. This setting is an array of socket paths that sandboxed commands may connect to on macOS. Yuki adds just the agent's path to settings.json:

```json
{
  "sandbox": {
    "network": {
      "allowUnixSockets": ["~/.ssh-agent.sock"]
    }
  }
}
```

Each path deserves scrutiny, since one socket can grant broad access. Listing `/var/run/docker.sock`, for instance, lets a sandboxed command control the Docker daemon. Claude Code ignores the list on Linux and WSL2.